**A Claude Code watch can push and reply before you look**

A watch is the work that Claude keeps doing on a pull request from your Claude Code session, after `/ship`'s review or when you type `/steward`. In auto mode, or where your rules or the sandbox allow a command, a watch can push commits or answer a reviewer before you have seen them. If you want to review those actions beforehand, you can ask Claude to check with you first.